A finance director at a large retailer has watched developers benefit from AI agents and asks which non-coding tasks have actually paid off elsewhere. The 2026 State of AI Agents Report on claude.com asked respondents which agentic tasks had been most impactful for their organization. Beyond coding, data analysis and report generation ranked first, named by 60% of respondents. Internal process automation came second at 48%.

Enterprises rated both higher than the overall average: 65% named data analysis and report generation, and 52% named internal process automation. The report explains the enterprise enthusiasm by noting that larger organizations typically have more data, more complex reporting requirements and more people spending time on analysis. Monthly finance reports are one of the examples it gives, which matches the director's own workload.